**`dontAsk`, `bypassPermissions` and plan mode: network-path reads in Claude Code**

Claude Code gives reads from a network path (a Windows UNC path, or a `/net` automount path on macOS and Linux) their own permission prompt, and some permission modes handle it differently. `dontAsk` mode denies the read instead of prompting. `bypassPermissions` mode lets the read run without this prompt. Plan mode can also run the read without the prompt, but the condition is an interactive terminal session in which bypass permissions are available.